**`use_azure_ad: true` on AKS, ACI and App Service**

`use_azure_ad: true`, set in the `auth` block of a Claude apps gateway's `foundry` upstream for Microsoft Foundry, picks up the hosting platform's identity. On AKS with workload identity, federate a User-Assigned Managed Identity with the cluster's OIDC issuer and bind it to the gateway's service account, and the setting finds it via `WorkloadIdentityCredential`. On ACI or App Service, enable a system-assigned or user-assigned managed identity on the resource.

```yaml
upstreams:
  - provider: foundry
    resource: example-foundry
    auth: { use_azure_ad: true }
```